The "Enter model name" screen is where a Claude for Outlook user types a model ID at sign-in. On an LLM gateway with `gateway_api_format: anthropic`, a signed-in user needs to log out and use it only when `GET /v1/models` can't include any Claude models and the gateway can't serve the ID on the `model` line of the failed message's error details. The ID must be the exact Anthropic model ID of a supported model that the gateway serves, such as `claude-opus-5`. The add-in doesn't test it at sign-in, so a wrong ID surfaces only when a message fails. Logging out deletes saved Outlook conversations.